`CLAUDE_CODE_FORK_SUBAGENT=1` began working in non-interactive sessions, meaning the SDK and `claude -p`, in Claude Code 2.1.121. Two other integration changes came in that release. Vertex AI gained support for X.509 certificate-based Workload Identity Federation (mTLS ADC). In the SDK, `mcp_authenticate` began supporting `redirectUri` for custom scheme completion and claude.ai connectors.

```bash
CLAUDE_CODE_FORK_SUBAGENT=1 claude -p
```